An agency built a wedding-planning assistant on its own account and is handing it to the client, along with months of saved chats from Claude Fable 5.2. The client intends to resume those chats with the client's own, unrelated account.

The saved chats include `thinking` blocks, which carry Claude Fable 5.2's earlier reasoning. On Claude Platform, the API drops Claude Fable 5.2 thinking blocks that another account produced, so a conversation resumed through the client's account loses the reasoning recorded under the agency's account. To keep it, replay each stored conversation through the account that produced it, or through an account linked to it. For the handoff, that means tracking which account created each chat and sending the old ones through the agency's account or a linked one. The same rule applies to Claude Mythos 5.2 thinking blocks.